An owner has to act before people on a Claude Team or Enterprise plan can ask Claude to send files to a supported connected app or to save files from one. Until that owner switches the capability on, it remains off for the plan. This owner-controlled setting governs file transfers with connectors, the feature announced in Claude's changelog as "Transfer files with connectors".